**Why a key can stop the gateway from starting**

An encrypted key, a key that isn't RSA, an RSA key under 2048 bits, or a key in a form other than PKCS#8 or PKCS#1 PEM will each make the Claude apps gateway refuse to start. These checks apply to the private key given as `private_key_pem` in the `oidc.client_assertion` block of `gateway.yaml`. That key is used for certificate client authentication (`private_key_jwt`), supported on gateway servers running Claude Code v2.1.284 or later.